Claude Haiku 5.5 declines, Claude Sonnet 5.5 answers: what does the program show? In a Python retry loop over `["claude-haiku-5-5", "claude-sonnet-5-5"]`, the `response` variable ends up holding the second model's reply, since the loop breaks at the first `stop_reason` that isn't `"refusal"`. Displaying its model and stop reason uses one statement:

```python
print(response.model, response.stop_reason)
```

For this sequence of Claude API calls, the output reads `claude-sonnet-5-5 end_turn`.